The volunteer who maintains a community choir's website needs several kinds of video call: quick ones started on the spot, a single concert briefing on a set date, and a rehearsal series that repeats on a schedule. She wonders which number marks each kind in a request to Zoom.

The rest-api skill of the Zoom plugin, a partner-built Claude plugin in anthropics/knowledge-work-plugins, lists four values for a meeting's `type` field:

| Value | Type | Description |
|---|---|---|
| `1` | Instant | Start immediately, no fixed time |
| `2` | Scheduled | Fixed date/time |
| `3` | Recurring (no fixed time) | PMI meetings |
| `8` | Recurring (fixed time) | Series with schedule |

Her quick calls take `1`, the briefing takes `2`, and the rehearsal series takes `8`. The values are not consecutive: the two recurring kinds are `3` and `8`.